Fewer than 10 study materials shared during setup is the threshold at which Anthropic's law-student plugin marks a profile as thin. Below that count, the config file gets a note at the top, placed beneath the written-on date, that records how many materials the profile was built from. It advises collecting more outlines, graded essays or old exams and then re-running `/law-student:cold-start-interview --redo`. The marker is `> LIMITED DATA`, written by the `cold-start-interview` skill in the claude-for-legal repository.